Members of a sailing club use an app in which Claude asks the club's own server for tide times. The volunteer who wrote it fears a fee each time Claude triggers that lookup, so she caps the lookups at five a day.

A per-call fee is not a reason for the cap. The tide function is a client-side tool on the Claude API: Claude returns a `tool_use` block, her application runs the lookup, and a `tool_result` block carries the answer back. Client-side tools are priced the same as any other Claude API request, by input and output tokens. The tool definition and those blocks still count as tokens.

Server-side tools, which run on Anthropic's infrastructure, are different. They can incur additional charges based on their specific usage. If she adds the web search tool for harbor news, it charges per search performed, on top of tokens.